A slow PowerShell parser in Claude Code can be retried, and a user may want to keep the first attempt and the retry from running at the same time. Version 2.1.333 added a setting for this: it stops the slow parser first, before the retry begins. The setting is the environment variable `CLAUDE_CODE_DISABLE_POWERSHELL_PARSER_OVERLAP`, given the value `1`.

```
CLAUDE_CODE_DISABLE_POWERSHELL_PARSER_OVERLAP=1
```